**A teammate wrote `if stop_details is not None: treat as refused` for our Claude API client. Safe shortcut?**

Only while Resumable Messages is off. In an ordinary Claude Messages API response, `stop_details` is filled in for a refusal and is `null` for all other stop reasons, so the shortcut happens to work there.

Turning on Resumable Messages breaks it. With that feature, each response includes `stop_details`, and the object's `type` holds the same value as `stop_reason`. Your teammate's check would then mark every response as refused, including normal ones. Compare `stop_reason` with `"refusal"` instead, which gives the right answer whether or not Resumable Messages is on.